**`is_error: True` on a Claude API tool result**

The `is_error` field of a tool result block tells Claude whether the tool failed. Set it to `True` when the tool raised an exception, and put the error text in `content`. A failed tool still needs a result block, so a Python application wraps the call in `try`/`except`. Here `tool_request` is Claude's tool use block and `run_tool` is your own function that executes it.

```python
try:
    tool_output = run_tool(tool_request.name, tool_request.input)
    tool_result_block = {
        "type": "tool_result",
        "tool_use_id": tool_request.id,
        "content": json.dumps(tool_output),
        "is_error": False
    }
except Exception as e:
    tool_result_block = {
        "type": "tool_result",
        "tool_use_id": tool_request.id,
        "content": f"Error: {e}",
        "is_error": True
    }
```